Dispatchers at a moving company retype Claude's text tables into Excel by hand. The developer wants one script that ends with a workbook on disk.

Agent Skills fit this job: Anthropic's pre-built `xlsx` Skill creates the spreadsheet through the code execution tool, and the Files API downloads it. The Python SDK script creates the message, pulls file IDs from the tool result blocks, then fetches metadata and content for each ID:

```python
client = anthropic.Anthropic()
response = client.messages.create(
    model="claude-opus-5-6",
    max_tokens=4096,
    container={"skills": [{"type": "anthropic", "skill_id": "xlsx", "version": "latest"}]},
    messages=[{"role": "user", "content": "Create an Excel truck schedule template"}],
    tools=[{"type": "code_execution_20250825", "name": "code_execution"}],
)
for item in response.content:
    if item.type == "bash_code_execution_tool_result":
        if item.content.type == "bash_code_execution_result":
            for file in item.content.content:
                file_id = file.file_id
                file_metadata = client.files.retrieve_metadata(file_id=file_id)
                file_content = client.files.download(file_id=file_id)
                file_content.write_to_file(file_metadata.filename)
```

The `retrieve_metadata` call supplies the filename, `download` supplies the content, and `write_to_file` saves it. The model must be one that supports the code execution tool.